Customers of a software company keep getting outdated answers from the support bot, and the technical writer who maintains the help content wants to fix that. Some of her material lives on a public documentation site, while the rest sits in a separate content management system (CMS).

The knowledge-base sync pipeline scenario in the virtual-agent skill of the Zoom plugin, a partner-built Claude plugin in anthropics/knowledge-work-plugins, matches the method to the content for Zoom Virtual Agent. Documentation that can be crawled should use web sync. An external CMS should use a custom API connector for pull/push synchronization. On timing, the skill recommends re-running the sync on the content release cadence. For this writer, that means web sync for the documentation site, a custom API connector for the CMS, and another sync each time she releases updated content.